A software architect notices that her company's product is all buttons, menus and web pages made for people. As customers start handing multi-step jobs to AI agents, she wonders how an agent is supposed to use it dependably.

Anthropic's view is that traditional software is built for humans using web interfaces, and that the Model Context Protocol (MCP) provides a parallel interface designed for AI interaction. An application offers this interface by making its tools and data available through an MCP Server. According to Anthropic, this lets applications become AI-native and makes integrations between AI models and existing tools better and more reliable. Anthropic also calls MCP a foundational protocol for agents: as more applications adopt it, AI agents that independently handle complex, multi-step workflows become increasingly practical.